Subtitles for a cooking channel are cleaned up by a Ruby job that ran on Claude Opus 4.8 and never passed `thinking:`. The editor points it at Claude Opus 5 and asks whether the untouched request still means "no reasoning step".

It no longer does. On Opus 4.8 and 4.7, omitting `thinking:` meant no thinking. On Claude Opus 5, thinking is on by default: leaving the argument out runs adaptive thinking, the same as sending `{ type: "adaptive" }`.

To get the old behaviour on Claude Opus 5 with the Anthropic Ruby SDK, the job has to turn thinking off explicitly in `client.messages.create`:

```ruby
thinking: { type: "disabled" }
```

Claude Opus 5 accepts this only when effort (`output_config.effort`) is `high` or lower. Pairing it with `xhigh` or `max` returns a 400. The default effort on Claude Opus 5 is `high`, which falls inside the accepted range.